Zoom Agentic Search for Claude gives responses that are grounded and permission-aware, according to its Claude Marketplace listing. The listing says that it produces these responses using Zoom's unified context layer. Grounded refers to answers drawn from the user's conversations and enterprise knowledge, and permission-aware refers to retrieval that respects the permissions the user already has.